# How to handle refusals from the Claude Platform OAuth revocation endpoint

The revocation endpoint, `https://auth.claude.com/v1/oauth/revoke`, ends the connections between your app and customers. It is part of Claude Platform OAuth, a beta service. Your app authenticates with a client assertion, a short-lived JWT signed by your own identity provider, or with a client secret if it is a confidential client.

1. **Look for a string `error`.** Most refusals are HTTP 400 with a JSON body holding `error` and `error_description`.

2. **On `invalid_request`, inspect what you sent.** Exactly one of `token`, `connection_id`, and `user_profile_id` must be present, and both zero and several are refused. A malformed ID or a credential in the URL query string draws the same error.

3. **On `invalid_client`, compare the assertion with the required claims yourself.** `auth.claude.com` couldn't authenticate your app. The app's **Client authentication history** in the Claude Console names the failed check for PAR and token requests, where the error means an unknown client ID or a failed assertion check, but it records nothing for revocation.

4. **With no string `error`, go by status.** The body might not be JSON, and if it is, `error` holds an object.

| Status | Cause | Action |
| --- | --- | --- |
| `400` | A parameter exceeds its length limit | Fix the request, with no retry |
| `429` | Too many failed requests from your IP address | Retry with backoff |
| `500` | The server failed to process it | Retry with backoff, and contact support if it persists |
| `501` | Anthropic turned the endpoint off | No retry, and contact support |
| `503` | The request didn't finish | Retry with backoff |

5. **After a `503`, keep the parameters and get a new client assertion.** Connections already ended stay ended. The retry completes the remainder, and its `revoked_connection_ids` list omits those earlier connections.